**Q: I've always set `aud` to the token endpoint URL in client assertions, since RFC 7523 allows it. Same thing for MCP, right?**

Not for MCP. RFC 7523 did permit the token endpoint URL as the audience, but RFC 10070 disallows it. In a JWT assertion for the OAuth Client Credentials extension of the Model Context Protocol (MCP), the `aud` claim carries the authorization server's issuer identifier. You find that identifier in the `issuer` value of the authorization server's metadata. It has to be the only value in the claim, so listing the issuer alongside the token endpoint URL isn't correct either. Replace the endpoint URL with the issuer identifier before your client signs the assertion.